The registrar of a community sports league, Aoife, fills in hundreds of PDF entry forms each season and wants to automate it. A first attempt with one library left the fields mangled, so she is choosing again.

The pdf skill reference of the research agent in Anthropic's claude-agent-sdk-demos repository gives two tips for form filling. Its claim about tools is that pdf-lib maintains form structure better than most alternatives. pdf-lib is an MIT-licensed JavaScript library for creating and modifying PDF documents in any JavaScript environment, and it opens an existing file with `await PDFDocument.load(existingPdfBytes)`.

The second tip concerns order of work: pre-validate form fields before processing. For Aoife that means checking the fields first and only then running the fill. Intact fields are her main concern, which is the property the reference credits to pdf-lib.